**A frontend reviewer that starts with two skills**

To have every delegated frontend review in Claude Code apply an `accessibility-audit` skill and a `performance-check` skill, either create a new custom subagent or edit the markdown file of one that already exists. In both cases, the two skill names go in the YAML frontmatter's `skills` field, the last field shown here:

```yaml
---
name: frontend-security-accessibility-reviewer
description: "Use this agent when you need to review frontend code for accessibility..."
tools: Bash, Glob, Grep, Read, WebFetch, WebSearch, Skill
model: sonnet
color: blue
skills: accessibility-audit, performance-check
---
```